A vault `environment_variable` credential is the first-class way, in Claude Managed Agents cloud environments, to let an agent call a third-party API or run a CLI that needs a secret. The agent's shell sees only an opaque placeholder. The real secret is substituted at egress, when the request goes out. This option applies to cloud environments; self-hosted sandboxes do not yet support environment-variable credentials.